A platform engineer at a logistics firm wants to let dispatchers use a publicly listed MCP server. Her manager asks who checked that server for security problems, and she assumes the official listing did.

The listing she means is the MCP Registry, the official centralized metadata repository for publicly accessible MCP servers, currently in preview. It delegates security scanning to two other parties. One is the underlying package registries, such as npm, PyPI and Docker Hub, which host the server's code and run their own scanning and vulnerability detection. The other is downstream aggregators, such as MCP server marketplaces, which can add security checks, ratings or curation. To answer her manager, she should find out which package registry hosts the server and what checks, if any, her marketplace adds.